Reporting a download changes what happens to a result that has no text. Normally, in the Claude API's browser use tool (`browser_toolset_20260801`), an image-only `screenshot` result shows Claude no tab information even with a `browser_state` block attached. Nothing is rendered or remembered until a later result has text plus the block, and a brief text block next to the image avoids that delay. If the block's `state_changes` contains a download event, though, the API creates a text block for the download lines. The tab summary, known as the `Tab Context` footer, then follows those lines.